**Failed agent runs still cost tokens**

Every token used before a failure counts as consumed, so a tracker that records only successful Claude Agent SDK calls will undercount. The fix is to read cost data from any result message, whether its `subtype` is `success` or an error. Both kinds carry `usage` and the estimated `total_cost_usd`, although `usage` can fall short on `error_max_budget_usd` results and cost fields may be zeroed after a crash. Python code should confirm that a value isn't `None` first, since the two fields are optional there:

```python
if isinstance(message, ResultMessage) and message.total_cost_usd is not None:
    call_cost = message.total_cost_usd
```